**Customer A: marketing and support share one Claude organization. Customer B: research and ops each have their own. How many user profiles for Linked billing?**

Three: one for Customer A and two for Customer B. In Linked billing (beta on the Claude API), a user profile is your record for a customer, and within a single app the pairing is one to one. An organization links to no more than one of your profiles, and a profile links to no more than one organization. So count organizations, not teams: A's teams share a profile, and B gets a profile per organization. Two situations change which profile you create: having a profile for each person, and reselling API access.